A brewery's IT contractor has a standard script that drops a `README.txt` and an ownership marker file into every Amazon S3 bucket the company has. The next target is the bucket connected to the taproom's beer-pairing assistant, built on the Claude API.

That bucket should be excluded from the script. It is customer-owned storage for Enterprise Frontier Safeguards (EFS), a beta in which Sealed Safety Data (encrypted prompts, responses and model reasoning) is written to a bucket in the customer's own cloud account. Owning the bucket doesn't make it general-purpose space: nothing else should be written to it, and its existing contents should be left as they are.

A single exception exists. If the bucket receives Safety Cases, which people at your organization review under EFS, your team may write its response files there. A README, a marker file or a backup doesn't qualify, so the contractor keeps those notes elsewhere.